When an AI research agent chains datasets, models, and analysis pipelines into one end-to-end workflow, a researcher may want to examine each step. That is possible when inputs and outputs are recorded before the agent picks its next action. This inspectable design belongs to ToolUniverse, the ecosystem for AI scientists whose integration with Claude is a Claude Desktop App desktop extension.